The operations lead at a small design studio handles vendor contracts herself. She has no law degree, though the studio can call an outside firm. She asks whether a contracts tool aimed at in-house teams can reflect that.

Anthropic's commercial-legal plugin, in the claude-for-legal repository, records this in the "Who's using this" section of its practice profile, the file its cold-start interview writes and every skill reads first. The role is one of three options: lawyer / legal professional, non-lawyer with attorney access, or non-lawyer without attorney access. A non-lawyer's profile also fills in an attorney contact, which can be a name, a team or an outside firm. Her entry would read:

```markdown
**Role:** Non-lawyer with attorney access
**Attorney contact:** Outside firm
```

The role also determines which header is prepended to the plugin's analyses, and non-lawyers get one marked as research notes rather than attorney work product.